Avoiding regressions in important product behaviors when a new model is swapped in is what a long set of evaluations (evals) gives the Devin team confidence about, according to co-founder and CPO Walden Yan. CEO Scott Wu described what those tests check: the mechanics of editing a file, finding the codebase files that correspond to a user-described issue, and end-to-end work of the kind expected from a software engineer. Both were speaking with Anthropic about the internal evals at Cognition, the company that makes Devin.